**Q: I'm poking around the chief of staff agent in Anthropic's claude-cookbooks repo. Is there something built in for writing a strategy document, and where does it live?**

Yes. The chief of staff agent, one of the Claude Agent SDK examples in the claude-cookbooks GitHub repository, includes a custom slash command called `strategic-brief`. You will find its definition at `claude_agent_sdk/chief_of_staff_agent/.claude/commands/strategic-brief.md`. The file states its purpose in its description field:

```
description: Generate a comprehensive strategic brief by coordinating analysis from both financial and talent perspectives
```

So the command is meant to produce one full strategic brief that draws on two angles, money and people. It does this by having Claude work with two subagents (helper agents that handle a delegated part of the job) named `financial-analyst` and `recruiter`.